**Q: I'm new to helping people with Zoom integrations, and I keep getting messages that just say the Meeting SDK is broken. Does the Zoom plugin for Claude have anything for that?**

It does. The Zoom plugin is a partner-built Claude plugin in Anthropic's `anthropics/knowledge-work-plugins` GitHub repository, meant for planning, building and debugging Zoom integrations. Its Meeting SDK skill includes a reference titled "Meeting SDK Triage Intake (What to Ask First)". The reference describes itself as the fastest way to turn a vague "Meeting SDK isn't working" question into an answer. It is a list of questions to ask the developer first, covering the SDK and platform, the web view, the role, the exact inputs, the symptom, and a reproduction with logs.